**`BetaFallbackState`: where the next request starts**

`BetaFallbackState` stores one thing for the client-side refusal fallback middleware (beta) in the Claude SDKs: the position of the fallback entry that took over after a refusal. Any later request that shares this object begins at that entry. In Python, the state is passed with a `with` block:

```python
state = BetaFallbackState()
with state:
    ...  # Create a Message calls through the beta namespace
```

Leaving the state out is allowed. Each request then begins at the model that you asked for, and every SDK except Go logs one warning.